**Upgrading to Claude 5.x without losing my extraction pipeline**

*Hi! My pipeline depends on Claude returning JSON that fits my schema. I'd like to try the 5.x Opus, Sonnet and Haiku models side by side. Which ones can I include in the comparison?*

Seven models across those three families support structured outputs, the Claude Platform feature that makes the response follow a JSON schema sent with the request:

- Opus: `claude-opus-5`, `claude-opus-5-5` and `claude-opus-5-6`
- Sonnet: `claude-sonnet-5`, `claude-sonnet-5-5` and `claude-sonnet-5-6`
- Haiku: `claude-haiku-5-5`

Opus and Sonnet each give you three versions to test, while Haiku has one 5.x entry. In the Anthropic Python SDK, put the ID in the `model` argument of `client.messages.parse()`.